**Ordering the cases in a freight dashboard's event handler**

A freight broker's dashboard shows several agents gathering carrier quotes inside one session on Claude Managed Agents. Its developer is writing a state machine and needs to know what arrives, and in which order, when the session hits its spending cap.

For a session created with a budget, the pause appears on `GET /v1/sessions/{id}/events/stream` in this sequence:

1. `session.thread_status_idle`, sent for each thread as that thread pauses, normally with `stop_reason: budget_reached`.
2. `session.usage`, a snapshot of the session's cumulative usage and tracked list cost.
3. `session.status_idle` with `stop_reason: budget_reached`.

The handler can therefore dim individual rows at step one, store the cost at step two, and mark the whole job paused at step three. Step one should not decide the overall state: a thread whose last request both finishes its turn and crosses the cap reports `end_turn` there.